An access token printed by gcloud can authenticate the creation of a Managed Agents deployment, which is a beta feature. The request header is:

```bash
-H "Authorization: Bearer $(gcloud auth application-default print-access-token)"
```

The matching URL names a project, the `global` location and a workspace before ending in `/invoke/v1/deployments`:

```
https://claude.googleapis.com/v1/projects/$ANTHROPIC_GOOGLE_CLOUD_PROJECT/locations/global/workspaces/$ANTHROPIC_GOOGLE_CLOUD_WORKSPACE_ID/invoke/v1/deployments
```

That combination of token and address is how Create Deployment is called on Google Cloud (Anthropic managed).